**Repeating the same background every week**

Ingrid reviews her ad-sales team's open deals every week in Claude Cowork. Each time, she re-explains how her stages are defined and pastes in the same instructions from a notes file she keeps for the purpose.

A Cowork project removes that repetition. Someone who runs pipeline reviews weekly can create a project from the working folder, which is the folder on their machine that Cowork reads from and writes to. Stage criteria, instructions and memory then stay attached.

Ingrid first gathers her pipeline export, last week's review doc and her stage definitions in one folder and points Cowork at it. She then creates a Cowork project from that folder, so next week's review starts with her criteria and instructions already in place.